**Planning note: one thinking policy for a service that routes across Claude models**

Our tutoring service sends some conversations to Claude Opus 5.6 and others to Claude Haiku 4.5. Context editing (beta) works on all supported Claude models, so one `context_management` setting can serve both routes.

The reason to set it is that the defaults differ. With no `clear_thinking_20251015` edit in the request, each model applies its own default: Claude Opus 4.5 and later keep all prior thinking, while Claude Haiku 4.5 and earlier keep thinking only for the turn in progress. Thinking block clearing overrides that, and it is the strategy for managing context and prompt caching when a conversation carries thinking blocks from earlier turns.

The Opus route, in the Python SDK:

```python
response = client.beta.messages.create(
    model="claude-opus-5-6",
    max_tokens=16000,
    messages=[{"role": "user", "content": "Hello"}],
    betas=["context-management-2025-06-27"],
    context_management={
        "edits": [
            {
                "type": "clear_thinking_20251015",
                "keep": {"type": "thinking_turns", "value": 2},
            }
        ]
    },
)
```

`keep` determines how many recent assistant turns hold on to their thinking. It accepts `thinking_turns` with a value above 0, or `"all"` for every block.

We will always write `keep` out. Listing the strategy while omitting `keep` does not restore the model's own default. Such a request receives `{type: "thinking_turns", value: 1}` whichever model handles it, so Claude Opus 5.6 would go from retaining all prior thinking to retaining one turn's worth. Only a request that leaves the strategy out altogether gets the per-model default.